**Guaranteeing an action in Claude Code**

Formatting that has to follow every edit, or a command that has to be blocked each time, can't be left to an output style. A Claude Code output style is an instruction Claude follows, with nothing enforcing it. A guaranteed action needs to be carried out by Claude Code directly at a lifecycle event, independent of whether Claude follows a written request. The feature that works this way is a hook.